# Timeline of a Semester Handoff in the Legal-Clinic Plugin

This sequence follows a law school clinic's cases through `/semester-handoff`, the end-of-semester skill in the legal-clinic plugin of Anthropic's claude-for-legal repository.

**Before anything is written.** The skill needs the clinic's list of active cases as input. It does not build handoffs from scratch, and when a clinic keeps no such list, its instructions have Claude raise the gap as a blocker rather than invent cases.

**Per-case memos.** Two other skills supply material for each memo. `/deadlines` feeds the pending-deadlines section, and `/client-comms-log` feeds the communications history summary.

**Cohort summary.** When every per-case memo is done, the skill writes an overview of the whole cohort to this file:

```
~/.claude/plugins/config/claude-for-legal/legal-clinic/handoffs/[semester]/_summary.md
```

Among its sections are Unassigned, listing cases whose incoming student is "TBD", and a list of deadlines that fall within 30 days of semester start, taken from `deadlines.yaml`.

**Professor review.** Review depends on the clinic's supervision style. In a clinic that uses the formal review queue, each handoff memo goes to `/supervisor-review-queue` before the incoming student can receive it, and the professor approves it, edits it or sends it back.

**After review.** The reviewed memos are kept one per case:

```
~/.claude/plugins/config/claude-for-legal/legal-clinic/handoffs/[semester]/[case_id].md
```

**Before the next semester.** The professor assigns students to the cases listed under Unassigned.

**Start of the next semester.** Incoming students run `/ramp`, the plugin's onboarding skill. It reads the `handoffs/[most-recent-semester]/` folder and surfaces the memos for the cases each new student is taking on.